**Choosing the right tool entry for a Bedrock agent**

Four needs map to four entry types when you create an agent with the Claude Managed Agents beta on Amazon Bedrock. To switch groups of built-in tools on or off, add the built-in agent toolset. For tools served by an MCP server listed in `mcp_servers`, add an MCP toolset. When your own API client should execute the tool, define a custom tool. Access to the session's memory stores comes from the memory toolset. Every one of these entries belongs in the `tools` array of the Create Agent request.